**Denial-of-service guidance for MCP Server Cards**

The denial-of-service guidance in SEP-2127, the proposal created on 2026-01-21 for MCP Server Cards, has one recommendation for each side. Servers SHOULD rate-limit discovery endpoints, and clients SHOULD respect cache headers. Server Cards are publicly accessible, read-only HTTP documents describing remote Model Context Protocol (MCP) servers. The proposal is Final and kept as a historical record, with the normative caching requirements maintained in the `experimental-ext-server-card` repository.